Say a team wants its autonomous agents' sessions to execute on machines it operates itself rather than in Anthropic's cloud sandbox. In Claude Managed Agents (beta), that decision is not part of the agent's definition of model, system prompt, tools, MCP servers and skills. It is made in the environment. Of the environment's two options, the Anthropic-managed cloud sandbox and the self-hosted sandbox, this team configures the self-hosted sandbox.